Did the request get lost? A developer of a translation-glossary manager asked Anthropic to review registration through her Claude connector, and now the **Sign-up with Claude** column in the Claude Console reads **Test link only**. Her instinct is to send it in a second time.

She shouldn't. With sign-up from your connector, part of Signing in with Claude (in beta), an approved connector reads **Test link only** until Anthropic turns on the **Continue with Claude** dialog box. The label therefore doesn't reveal whether approval has happened; it says only that the dialog box appears on the test page and nowhere else. Anthropic doesn't email the result either. To find out whether her connector was approved, she contacts Anthropic support. The column reads **Live** when the dialog box is on its way to users.